**Q: I maintain our error-handling table. Which error codes did Anthropic Python SDK versions 2.21.0 through 2.24.0 introduce?**

Five error codes arrived across three of those December 2026 releases of the Anthropic Python SDK.

Version 2.21.0 (2026-12-14) added `mcp_server_name_invalid`. Version 2.23.0 (2026-12-18) added three: `organization_mcp_servers_disabled`, `organization_media_urls_disabled` and `schema_compilation_rate_limit_exceeded`. Version 2.24.0 (2026-12-21) added `cmek_not_approved`, which applies to message creation.

For your table, match the strings exactly as written, in snake_case, and note the version beside each code so that you know which SDK release first included it.